**Q: I remember one rejected tool schema killing every turn with a 400. Now I see `the API refused this tool's input schema` in the Claude Code debug log, but the session keeps going. What changed?**

You're remembering the behavior before Claude Code v2.1.300, when each turn that included a refused schema failed with a 400 error identifying the tool by its position. Newer versions recover. That debug line names the tool whose input schema the API rejected in a request; Claude Code then strips part or all of the schema and sends the request again, which leaves Claude able to call the tool.

If it's an MCP tool on a server you maintain, still correct the schema there, and validate incoming arguments, since Claude's calls might not match it.